**Q: Where does `files_from_dir` come from? I want to push my updated `financial_skill` folder to an Agent Skill that already exists in my Claude API workspace.**

A: It is a helper in the Python SDK's `anthropic.lib` module, and it uploads a whole Skill directory. Pass its result to `client.skills.versions.create`, along with the ID of the existing custom Skill:

```python
from anthropic.lib import files_from_dir

client = anthropic.Anthropic()

new_version = client.skills.versions.create(
    skill_id="skill_01AbCdEfGhIjKlMnOpQrStUv",
    files=files_from_dir("financial_skill"),
)
```

Sending the directory suits the way versions work: each one is a complete snapshot, and files that you leave out are not carried over from the earlier version. The folder needs its `SKILL.md`, with a `name` identical to the Skill's existing name. The returned object's `id` identifies the new version.